`get_prompt` is the method in a Python MCP (Model Context Protocol) client that retrieves a single prompt from the MCP server. It accepts the prompt's name and a dictionary of arguments typed `dict[str, str]`, passes both to the session's `get_prompt` method, and returns the `messages` field of the result.

```python
async def get_prompt(self, prompt_name, args: dict[str, str]):
    result = await self.session().get_prompt(prompt_name, args)
    return result.messages
```